**Q: I'm new to this. Before making any graphics, the social-content-engine skill showed me a count of designs and API calls and asked if I wanted to continue. Why the extra step?**

That is the pre-flight Canva budget at Step 4 of the social-content-engine skill in Anthropic's small-business plugin. Claude is told to state rows times candidates, the resulting number of designs and the approximate API calls, then ask whether to proceed at the default of 3 candidates per row. The skill's gotchas file gives this example:

```
Step 4: "8 Canva rows × 3 candidates = 24 designs, ~120 API calls.
Proceed at default 3 candidates per row?"
```

Without such a budget, you can hit Canva's quota mid-campaign, which shows up as `RATE_LIMIT_EXCEEDED`, with no clear recovery path.